Lucía, an operations lead at a retail chain, wants her dashboard to show how old each group is and when it last changed. Her developer asks what date format to expect and whether a date will always be there.

Both dates come from the Claude API's Get Compliance Group endpoint, `GET /v1/compliance/groups/{group_id}`. `created_at` is the group creation timestamp and `updated_at` is the group last-updated timestamp. Each is a date-time string in RFC 3339 format, as in this excerpt:

```json
{
  "created_at": "2025-03-12T18:22:41.123456Z",
  "updated_at": "2025-03-14T09:05:17.456789Z"
}
```

A date is not guaranteed, because either field can be null. The developer therefore checks each value for null before parsing it as RFC 3339, and the dashboard leaves the cell blank when no timestamp is returned.